A newly hired systems administrator at a publishing house learns that the company's staff use Claude on their desktops through Amazon Bedrock. Reading Anthropic's release notes, she can't tell which admin items concern her company. The term to look for is Claude Desktop on third-party (3P). It is the setup in which Claude runs through a provider that the organization chooses, and Amazon Bedrock is one example of such a provider. The label matters because some controls are listed for that setup. In Anthropic's December 12, 2026 changelog, the items for 3P organizations are turning off "Always allow" for changes in other apps, updating the firewall allowlist for Microsoft 365 files, keeping connector sign-in working, and turning off live artifacts.